**Troubleshooting "tool_use ids were found without tool_result blocks immediately after"**

"tool_use ids were found without tool_result blocks immediately after" is an error message from the Claude API, and the response to it is to review how tool results are formatted. Useful points to verify are that each `tool_use` block from Claude has one `tool_result` block whose `tool_use_id` equals its `id`, that the results sit in the `user` message directly following the assistant message, and that they come before any text in that message's content array.